**Who owns what in a report-pack run**

In Anthropic's Small Business plugin, `report-pack` is the skill that delivers an owner's recurring report on a schedule. It relies on other skills, and its instructions to Claude mark where each one's job begins and ends.

| Skill | Its job | What `report-pack` tells Claude |
|---|---|---|
| `report-builder` | It owns the spec, the math and the workbook. | Claude must not rebuild report logic inside `report-pack`. |
| `business-pulse` | It owns the pulse numbers, the context snapshot for the same period. | Claude must not recompute them, so that only one set of figures exists. |
| `build-connector` | It connects a tool that isn't yet connected or listed. | The new tool joins like any other optional connector, under the same approval gates. |

The first two rows follow one pattern. A calculation has a single owner, and `report-pack` invokes that owner without producing its own version of the result. The report's math stays with `report-builder`, and the cash, sales trend and pipeline figures stay with `business-pulse`.

The third row differs because it adds a data source to the flow. A tool that arrives through `build-connector` is optional in the same way as the connectors that were tested with the skill. It also remains subject to the approval gates, the points at which the owner has to agree before work proceeds.

The owner's own part depends on the kind of run. A brand-new pack gets one confirmation from the owner before it runs. On a scheduled run the owner has no part at all: the skill tells Claude to ask nothing, because "Scheduled means it arrives without the owner in the loop."